**Q: I assume I can drop a demo link and a short product pitch into my first LinkedIn message when I follow Common Room's outreach guidelines, as long as it's under the length limit?**

Neither is allowed. The formats guide in the Common Room plugin's compose-outreach skill lists "No attachments, no links in the first message" among its LinkedIn constraints, so a demo link is out and so is an attached file. The pitch is ruled out as well: the guide's wording is "No pitch — just open a door". These constraints sit alongside the 300-character maximum, so staying short does not make a link or pitch acceptable. The guide's sample message names no product and ends with "Open to a quick chat?"